Common mistakes in producing Canva designs for a small-business campaign, such as generating without a budget or shipping placeholder graphics, are catalogued in a reference file that pairs bad examples with good ones. The file is `gotchas.md`, and it belongs to the canva-creator skill. Anthropic ships that skill as part of its small-business plugin in the `anthropics/knowledge-work-plugins` repository on GitHub.